**`report_progress` (MCP Python SDK)**

`report_progress` is the MCP Python SDK method that sends a progress update, a short message telling the client, such as Claude Code, how far along a tool is. Call it as `await ctx.report_progress(...)` from an `async def` tool that has a parameter of type `Context`. The SDK fills in that parameter. Pass a number for the work done so far, either an integer or a decimal, and make it go up every time.

```python
from mcp.server.mcpserver import Context

@mcp.tool()
async def install_on_tablets(version: str, ctx: Context) -> str:
    """Install a software version on all 12 tablets."""
    for tablet in range(1, 13):
        await install(version, tablet)
        await ctx.report_progress(tablet)
    return "All 12 tablets have the new version."
```